Whether a customer links its Claude organization to one of your user profiles or a person links their Claude account to your app for sign-in, Claude Platform OAuth (beta) keeps a record of the link. You can recognize the record by its ID prefix, `ocon_`, and pass that ID to the revocation endpoint as `connection_id`. The name for this record is a connection.